**Anthropic managed versus Google managed: I figured the Google managed one would have fewer models with preserved thinking. Right?**

The model count is the same. Both Claude Models on Google Cloud offerings match the Claude API, listing preserved thinking for Claude Fable 5.2 and 5.1, Claude Mythos 5.2 and 5.1, Claude Opus 5.6 and 5.5, Claude Sonnet 5.6 and 5.5, and Claude Haiku 5.5. The feature governs whether those models can use thinking blocks returned from earlier turns.

They differ in which APIs are covered. Claude Models on Google Cloud (Anthropic managed) lists preserved thinking for the Messages API and for Managed Agents. Claude Models on Google Cloud (Google managed) lists it for the Messages API only.